`claude-opus-4-1-20250805` is the model ID of Claude Opus 4.1. Anthropic announced the model's deprecation on June 5, 2026 and scheduled its retirement on the Claude API for August 5, 2026. For applications that were sending requests to this ID, the recommended migration target was Claude Opus 4.8 (`claude-opus-4-8`).